"Runs on your machine, no account." These words close the description of a design plugin in the Claude marketplace and make two claims: the software works on the user's own computer, and the user does not have to hold an account for it. The plugin is CoDesign, whose included Codesign component is also marked "Runs on your computer".